**Q: Where do I set `GOPRIVATE` for Claude Code cloud sessions? Two hosts.**

Use the cloud environment's setup script, which runs before Claude starts working. Place this line, with your module's host, above any line that downloads modules:

```bash
go env -w GOPRIVATE=go.example.com
```

For two or more hosts, separate them with commas:

```bash
go env -w GOPRIVATE=go.example.com,code.example.org
```

Include only hosts you trust, because Go skips `sum.golang.org` verification for every host in `GOPRIVATE`.

Check the environment's environment variables as well. If `GOPRIVATE` is defined there, that value overrides what the setup script writes, so add the hosts to it too. In an Anthropic-hosted environment with **Limited** network access, each host also belongs in the **Allowed domains** field.